**Is it safe to bulk-remove everyone from the IdP app after migrating?**

*We've finished moving from Claude Enterprise to Claude Desktop on our cloud provider, managed through the Enterprise Admin Console. My plan is to unassign everyone from the identity provider app and let SCIM clear out the old org. Any catch?*

Possibly. With SCIM, users you remove from your IdP app are removed from Claude Enterprise automatically, so the plan does what you expect for the old organization. The catch applies when your Enterprise Admin Console organization shares the same SCIM directory. In that case, check how removing users from the IdP app affects the console organization first, and only then remove them. Removed users lose access immediately, so make that check ahead of the bulk change.